**I enabled our federation rule for a new workspace and the call succeeded, yet token exchange into that workspace gets rejected. What did I miss?**

Check whether the rule's target service account is a member of that workspace. The Claude API's Add Federation Rule Workspace endpoint, `POST /v1/organizations/federation_rules/{federation_rule_id}/workspaces`, does not verify that membership when you enable the rule, so the call can succeed without it. The requirement applies later: token exchange into the workspace is rejected unless the target service account is a member. The default workspace behaves differently, because the target service account is implicitly a member there. For any other workspace, a successful enable response tells you nothing about membership, so confirm it separately.